# Reading and changing Google-managed project data controls in the Claude API

The beta Claude API has two endpoints for the data controls of a Google Cloud project used with Claude on Google Cloud's Agent Platform. Both use the same path, which contains a `{project_number}` placeholder for the project, and the HTTP method decides whether a call reads the settings or changes them.

| | Get Google-Managed Project Data Controls | Update Google-Managed Project Data Controls |
|---|---|---|
| Method | `GET` | `POST` |
| Path | `/v1/organizations/providers/google/projects/{project_number}/data_controls` | `/v1/organizations/providers/google/projects/{project_number}/data_controls` |
| Purpose | Retrieves the project's encryption keys and storage buckets | Turns a control on or off, or changes the key or bucket set for a region |
| Handling of regions | Reports each region's status | Keeps omitted regions as they are |

The `GET` endpoint is the read side. Its response covers the Google Cloud project's encryption keys and storage buckets for Claude on the Agent Platform, and it gives a status for each region.

The `POST` endpoint is the write side, and it handles two kinds of change. One is switching a control on or off. The other is replacing the key or the bucket that is set for a particular region.

An update is partial rather than a full replacement. Anthropic's documentation for the endpoint says: "Controls and regions that you leave out stay as they are." A request therefore needs to name only the controls and regions being changed, and leaving one out does not turn it off or clear it.